**Quick terminology check: what does "Transcript" mean in Enterprise Frontier Safeguards?**

A Transcript is a readable copy of a prompt and its response, meant for your team to read. It is one of three data categories that can go into a customer-owned storage bucket (a bucket in your own cloud account) in Enterprise Frontier Safeguards (EFS, in beta).

Readability is what separates it from Sealed Safety Data, which holds prompts, responses, and model reasoning encrypted in Anthropic's format. It also differs from Safety Correspondence, which covers Safety Cases, Safety Notices, and your Safety Case Responses and never includes prompts or responses. When a teammate needs to see what was asked and what came back, the Transcript is the category that contains it in readable form.